To test savings, a podcast show-notes editor turns prompt caching on or off at random for each request. Long editing sessions now break with a 400 whose `error_code` is `thread_fingerprint_mismatch`.

The sessions run on message threads, the Claude Messages API beta (header `message-threads-2026-08-12` on every request) that stores the conversation on the server between turns. A thread has fixed fields that must stay the same on all of its requests, and the top-level `cache_control` is one of them. To cache each turn, it goes on every request.

There are two fixes. The editor can make its choice once per session and keep the fixed fields identical from the create request onward. Or, when a fixed field has to change, it can start a new thread by sending the full conversation with `"thread": {"type": "create"}`.